The newest version of a member-owned plugin is not necessarily the one being served. Under a Claude Platform change dated January 7, 2027 and rolling out to organizations over time, a member can stay on their current version while an update synced from Git waits for its content scan. Revise your code if it equates "newest" with "served," or if it detects failed updates by reading the plugin's scan result. This applies to integrations built on the Plugins API.